The `international-expansion` skill in Anthropic's employment-legal plugin (claude-for-legal repository) states its rationale up front: international hiring gets handled sloppily at scaleups "because nobody owns the full picture." By the skill's account, Legal knows the employment-law questions but not the questions about permanent establishment (PE) risk, Finance knows the cost model but not the employee-representation triggers, and HR knows the comp benchmarks but not the Day 1 compliance requirements.